**Should `actor` be a list in my data model?** I assumed a flagged message might carry both the app's credential and the end user who typed it.

Model it as one nullable value. For each message, the beta Safety Cases API reports at most one sender in `actor`, and the field is `null` when Anthropic recorded no sender.

The author of the prompt comes from somewhere else: your own logs of message IDs. Look up the flagged message's ID there to find the person who wrote it. That step applies on Claude Platform even when you get a `user_actor`, since that type identifies the account and not the person who wrote the prompt.